A format rejected by Claude Platform's web fetch tool today is not guaranteed to stay rejected. Support covers text, HTML, and PDF, and that list may grow with no advance notice. An application that wants to block other kinds of content therefore can't count on the tool's refusal to do the job. The error code in question, returned when a content type isn't supported, is `unsupported_content_type`.